**Stating a preference once**

Luis starts every chat in Word by pasting the same reminder about how he wants reports written. He keeps it in a sticky note on his desktop and sometimes forgets it.

Persistent instructions in Claude for Word, the add-in for Pro, Max, Team, and Enterprise plans, replace the sticky note. Luis opens Settings in the add-in sidebar and types his preferences into the Instructions field. From then on they apply to every conversation in Word.

The scope stops at Word. Instructions set in Word are separate from Instructions set in Excel or PowerPoint, so a preference he enters for his reports has no effect in his spreadsheets or slide decks. If Luis wants the same preference in Excel or PowerPoint, he sets Instructions there as well.